**The `ScreenShare` React component: starting and stopping**

`ScreenShare`, the React example in the Zoom plugin's screen-share guide for the Zoom Video SDK for Web (anthropics/knowledge-work-plugins), tracks local sharing in an `isSharing` state. Its `startShare` function creates a canvas with `document.createElement('canvas')` and passes it to `stream.startShareScreen(canvas)`. Its `stopShare` function calls `stream.stopShareScreen()`. When the `passively-stop-share` event fires, meaning the user was forced to stop, the component sets `isSharing` back to false.

```typescript
const handlePassiveStop = () => {
  setIsSharing(false);
};

const startShare = async () => {
  try {
    const canvas = document.createElement('canvas');
    await stream.startShareScreen(canvas);
    setIsSharing(true);
  } catch (error) {
    console.error('Share failed:', error);
  }
};

const stopShare = async () => {
  await stream.stopShareScreen();
  setIsSharing(false);
};
```